**A tool that asks for a key**

Imagine configuring a tool whose settings offer a single field for Claude access, and that field expects a key. CLI sign-in, the usual route on a personal machine, doesn't help here. Neither does Workload Identity Federation, the route for CI and for servers with an identity provider. Claude Platform keeps a fallback for exactly this gap, where both preferred methods are ruled out, and that fallback is the Developer API key.